**Full per-language breakdown for Claude Haiku 5.5, please.**

Here are the zero-shot Global-MMLU results for Claude Haiku 5.5. Global-MMLU is a multilingual extension of the MMLU test set, and each value is a percentage of Haiku 5.5's own English score.

| Share of English score | Languages |
| --- | --- |
| 98.1% | Spanish, Portuguese (Brazil) |
| 97.7% | Italian, French, Chinese (Simplified) |
| 97.4% | German, Japanese |
| 97.1% | Indonesian |
| 97.0% | Korean |
| 96.6% | Arabic, Hindi |
| 95.4% | Bengali |
| 94.0% | Swahili |
| 87.0% | Yoruba |

Yoruba shows the largest gap from English, 7 points below Swahili. Read these as comparisons among languages within Haiku 5.5, not as a ranking against other Claude models, and treat differences under about 1 percentage point as measurement noise.